A chain of veterinary clinics has two Anthropic accounts: a Claude Console organization that powers its appointment-booking assistant, and a Claude Enterprise organization where vets and receptionists use Claude. The developer who maintains the booking assistant is asked to write one script that caps what each person can spend in both.

The Spend Limits API covers only one of the two. It sets a spend limit on each member, shows where that limit is inherited from, and handles members' requests for a higher one, but it is available to Claude Enterprise organizations only. The organization has to be on a Claude Enterprise plan, and Claude Platform (Claude Console) organizations have no access to it. The script can therefore manage the clinic staff's limits through endpoints such as `GET /v1/organizations/spend_limits/effective`, using an Enterprise Admin API key, while the Console organization stays outside its reach.